The tool access mode in Claude is set per conversation. It determines how connectors, the services connected to Claude, are loaded, and a selection of Auto, Always available, or On demand applies only to the conversation where it was made. The user can change it at any time. Tool access modes are available for all users on Claude, Cowork, Claude Desktop, and Claude Mobile (iOS and Android).